**Handling a custom field that is not there**

Because customers add fields of their own, and NetSuite in particular is heavily customised for each account, a skill may look for a custom field and find it absent. The intended response is to fall back and tell the user what could not be read, never to stop with a hard failure. Anthropic's Claude for Manufacturing plugin states this in its shared guidance, "Absent is not zero, and stale is not current."